An OAuth authorization server route counts like any other route toward the maximum of 100 on a Claude Enterprise MCP tunnel. Leaving it out of your tally can push the tunnel over the limit. Above 100 routes, the tunnel stack's tunnel client can't connect. The failure isn't confined to the extra routes, because none of that stack's routes work in this state.